**Parking a group on an empty access level is refused**

A contracts manager wants next quarter's interns set up early but inactive. His plan is to link their directory group to a placeholder seat tier with a $0 spend limit, yet the Admin Console won't accept it.

Claude for Government release 2026.11.03.1 made a breaking change to the Admin Console's Group mappings page, where directory groups are mapped to seat tiers. The page began refusing a seat tier that allows no models or has a $0 spend limit, because the group's members could not have used Claude for Government. A mapping that already pointed at such a tier stayed, which explains why an older placeholder mapping may still be listed.

To map the interns' group, he must choose a seat tier that allows at least one model and has a spend limit above $0.